When a Claude Code slash command needs its inputs one at a time, the prompt refers to them by position. In this example from the plugin-dev command-development skill, the first argument is an environment and the second is a version:

```markdown
Deploy to $1 environment using version $2
```

The numbered forms `$1`, `$2` and `$3` are the positional arguments. If the command instead wants everything that was passed, together in one string, the placeholder to write is `$ARGUMENTS`.